**Q: I'm new to this. My Claude Code artifact builds a little results file in the browser, and I'd like teammates to save it to their machines. How does that work?**

That is handled by the downloads capability. An artifact is the live web page Claude Code publishes from your session to claude.ai, and it is served under a strict Content Security Policy that limits what the page can do. To let people save a file that the page generates, Claude declares the downloads capability for the artifact. Tell Claude that viewers should be able to save the generated file when you ask for the page. The artifact stays private to you until you share it, so share it before your teammates try.